Rafael tags recipes in bulk for a cooking app whose team uses Claude through Google Cloud. He has spotted a typo in the prompt of a running job and wants to stop it from the shell where he already uses `gcloud`.

On Google Cloud (Anthropic managed), the beta Cancel a Message Batch request goes to `claude.googleapis.com` and authenticates with a gcloud access token:

```bash
curl https://claude.googleapis.com/v1/projects/$ANTHROPIC_GOOGLE_CLOUD_PROJECT/locations/global/workspaces/$ANTHROPIC_GOOGLE_CLOUD_WORKSPACE_ID/invoke/v1/messages/batches/$MESSAGE_BATCH_ID/cancel \
    -X POST \
    -H 'Content-Length: 0' \
    -H 'anthropic-version: 2026-10-21' \
    -H "Authorization: Bearer $(gcloud auth application-default print-access-token)"
```

The project, the workspace ID and the Message Batch ID all go into the URL, with the location set to `global`. The POST has an empty body. Rafael can send it any time before processing ends, and in-progress, non-interruptible requests may still complete.